# Design note: how environment networking affects `web_search` and `web_fetch` in Managed Agents

An agent on Claude Managed Agents (beta) that uses the `web_search` and `web_fetch` tools is subject to two controls. One lives on the environment, which configures the agent's sandbox. The other lives on the tool entries in the agent toolset.

## The environment control

A cloud environment's `networking` field decides what the sandbox can contact. In `limited` mode the permitted set is `allowed_hosts`, optionally widened by `allow_package_managers` and `allow_mcp_servers`. In `unrestricted` mode everything outbound is open except a general safety blocklist. `limited` is the mode to use unless the needed sites cannot be known in advance.

The two web tools run on Anthropic's servers, not in the sandbox, yet under `limited` they obey `allowed_hosts`:

- Fetching a URL whose host is not matched gives the agent an error result.
- Searching leaves out any result from a host that is not matched.
- If no host is listed, no page and no search result ever comes back.
- The two `allow_` flags widen sandbox access only and contribute no hosts to these tools.

The list is shared, which matters when designing it. Adding a host so that `web_fetch` can read it also lets the sandbox connect to that host.

## The toolset control

With `unrestricted` networking, or in a self-hosted environment (sandboxes on your own infrastructure), the environment places no limit on the two tools. Setting `allowed_domains` or `blocked_domains` on a tool's entry in the agent toolset restricts that tool further.